The Google Workspace integration, which Anthropic launched for the Claude apps on April 15, 2025, supports requests that span several kinds of work material. Anthropic's example is a user asking Claude to pull together meeting notes from last week, identify action items from follow-up email threads and search relevant documents for additional context. Claude provides inline citations with its answer, and the user can follow them to verify where the information came from.